**The Test & launch step in Claude's developer portal**

**Test & launch** is a step in the developer portal at claude.ai/directory/manage, where authors submit MCP servers to Claude's Connectors Directory. It asks the author to confirm that the server has been tested in Claude. That testing has two parts: adding the server to Claude as a custom connector, and calling each of its tools from a conversation. The test belongs on the checklist that authors complete before opening the portal.